# Worked example: predicting a Remote Control session's title in Claude Code

Remote Control makes a Claude Code session on your computer reachable from claude.ai/code or the Claude app. One way to reach it is by name in the session list, so the title matters. Claude Code takes the first of these that exists:

1. A name passed to `--name`, `--remote-control` or `/remote-control`
2. A title set with `/rename`
3. The last meaningful message in the existing conversation history
4. An auto-generated name such as `myhost-graceful-unicorn`

**Case A.** Priya starts an interactive session this way:

```bash
claude --remote-control "My Project"
```

Rule 1 applies, and the list shows "My Project".

**Case B.** She titled an ongoing conversation with `/rename`, then ran `/remote-control` with no argument. No name was passed, so rule 2 supplies the title.

**Case C.** She runs `claude remote-control` with no name and no history. Rule 4 generates a name that begins with the machine's hostname, or with the value of `--remote-control-session-name-prefix` if she set that flag. Because the name wasn't explicit, Claude Code changes the title to reflect her prompt once she sends one.

**Case D.** She renames a session in the Claude app. Back at her desk, `claude --resume` shows the new title, since renames from claude.ai or the Claude app update the local title too.

On her phone, the session list is in the Claude app's Code tab. She can also skip the list: the URL that Claude Code displays opens in any browser, and the QR code shown alongside it opens in the Claude app. Under `claude remote-control`, pressing spacebar toggles that QR code.